Receipts, a Claude Code plugin, saves the impact report it generates to the user's home directory, according to its listing in the Claude plugin marketplace. The same listing says that the report stays on the user's machine and is "published nowhere." The report itself summarizes what the user shipped and how their Claude Code usage divides among projects.